**I have notes on why my technique works, where it fits, where it breaks, and the errors people tend to hit. Where would each of those go in a Claude cookbook notebook?**

The cookbook-audit skill in Anthropic's claude-cookbooks repository describes an optional section for each. Your notes on why it works belong in How It Works, a brief explanation of the underlying mechanism. Where it fits goes under When to Use This, which covers appropriate use cases and contexts. Where it breaks matches Limitations & Considerations, the place for caveats, failure modes and constraints. The errors people hit go in Troubleshooting, which pairs common issues with solutions. All four are optional in the skill's structure, so a notebook is not required to have them.